Does a URL count as having appeared in the session once a custom tool has returned it? Not necessarily. In a Claude Managed Agents session with async tools, an address inside a custom tool's result might not be treated as a URL that appeared in the session. The feature that this affects is web fetch. Web fetch remains supported alongside async tools, and the caveat concerns URLs in custom tool results. Managed Agents is a beta product that uses the `managed-agents-2026-04-01` header.